**Q: `refreshBefore` came back `null` from `events/subscribe`. Bug?**

Only if you didn't ask for it. In SEP-3415, the MCP Events Extension proposal created 2026-10-05, `refreshBefore` is the server's grant of a webhook subscription's lifetime, and `null` means no expiry. The subscription then persists until you call `events/unsubscribe` or the server terminates it.

A server MUST NOT return `null` unless the client suggested `ttlMs: null` in the request, because no expiry exceeds every finite suggestion. So if you sent a finite `ttlMs` or omitted the field, a `null` grant breaks the rule. The reverse case is allowed: you can request `ttlMs: null` and receive a finite timestamp from a server unwilling to grant no expiry. Treat that like any other grant and refresh before it passes.